The volunteer editor of a neighborhood newsletter writes a short technology column for readers who use Claude at home. One reader wrote in, uneasy after noticing that the agreement for the service had been revised, and asked why a company would alter its terms at all. The editor would rather report the company's own reason than guess.

Anthropic has stated that reason. It says it reviews its policies and terms to ensure it is providing the highest level of protection and clarity for its users. It gave this explanation when announcing changes to its Consumer Terms of Service that took effect on May 1, 2024. That update offers the editor a concrete example: it clarified how users can pay for and manage subscriptions to consumer services like Claude Pro when purchased via an app. She can attribute the aim to Anthropic and point the reader to the full terms.